**Effort matching at the cost-plausibility screen**

Effort matching is the requirement that a cost projection use a token profile measured at the same effort as the cell being projected. It applies at the cost-plausibility screen, which decides which Claude model tiers stay in the grid of an eval-driven cost search. A profile taken at a different effort overstates a low-effort cell's cost by roughly the effort ratio. At the screen, that overstatement can exclude a tier silently.